An empty `data` array doesn't prove that a list has ended in the Safety Cases API (beta, Compliance API). Pages with few or no results can appear partway through, both for Safety Cases and for Safety Notices, Anthropic's messages about cases or the organization. A poller that stops at such a page can leave results unread. The right stop condition comes from the response's other field: while it has a value, pass that value in the `page` parameter and read on, and finish only when it's `null`. That field is `next_page`.